A parcel-locker network plans to retire the older model behind its field-support agent. Technicians rely on approving the agent's actions, so the upgrade candidate has to keep that control working.

The control is a permission policy in Claude Managed Agents (beta), such as `always_ask`, which holds each tool call for approval. Beyond the supported 4-series models, permission policies work with these:

- Opus: `claude-opus-5-6`, `claude-opus-5-5`, `claude-opus-5`
- Sonnet: `claude-sonnet-5-6`, `claude-sonnet-5-5`, `claude-sonnet-5`
- Haiku: `claude-haiku-5-5`
- Fable: `claude-fable-5-2`, `claude-fable-5-1`, `claude-fable-5`
- Mythos: `claude-mythos-5-2`, `claude-mythos-5-1`, `claude-mythos-5`, `claude-mythos-preview`

Any of these can go in the agent's `model` field, for example `model="claude-haiku-5-5"` in a Python `client.beta.agents.create` call, with the policy set in `tools`.